An admin whose Claude Enterprise organization still has Standard and Premium seats has no step to perform to start the move away from them. Anthropic handles the conversion by hand as it retires those two tiers. Afterward, the organization has one seat type with usage charged at API sticker price, and that usage-based seat is simply named Claude Enterprise.